**What permissions do my analysts need in Google Cloud before Claude Desktop can touch BigQuery?**

Each person needs two kinds of access for the BigQuery connection in Claude Desktop on third-party inference. One is the **MCP Tool User** role, whose identifier is `roles/mcp.toolUser`. The other is whichever BigQuery roles their queries require. Grant them together, to every user who will connect.

There is also a project-level step: enable the BigQuery MCP server, which is Google's remote server that Claude uses to reach BigQuery. Do this, and the role grants, in the Google Cloud project that holds your BigQuery data. Google's guide "Use the BigQuery MCP server" walks through both parts: https://docs.cloud.google.com/bigquery/docs/use-bigquery-mcp